**Briefing: write scopes for Zoom Contact Center configuration**

**Basis.** The Zoom plugin for Claude includes a classic OAuth scopes reference at `skills/oauth/references/classic-scopes.md`, under `partner-built/zoom-plugin` in `anthropics/knowledge-work-plugins`. It is drawn from developers.zoom.us/docs/integrations/oauth-scopes/ and pairs each scope, a named permission, with its associated APIs. For the six resources below, one write scope holds creation, change and removal together.

**Dispositions.** `contact_center_disposition:write:admin` ("Manage your contact center disposition information") creates, updates and deletes both dispositions and disposition sets.

**Inboxes.** `contact_center_inbox:write:admin` creates and updates an inbox, deletes inboxes, updates an inbox email notification and deletes inbox messages. Its counterpart, `contact_center_inbox:read:admin`, lists and gets inboxes, lists an inbox's or an account's messages and gets the email notification list.

**Operating hours.** Business hours and closure sets are created, updated and deleted under `contact_center_operating_hours:write:admin`. Listing and getting business hours, listing closures and getting a closure set use `contact_center_operating_hours:read:admin`.

**System statuses.** The preference scopes handle these. `contact_center_preference:write:admin` creates, updates and deletes a system status, and `contact_center_preference:read:admin` lists and gets them.

**Campaign contact lists.** `contact_center_outbound_campaign_contactlist:write:admin` creates, updates and removes an outbound campaign contact list. Getting and listing lists uses `contact_center_outbound_campaign_contactlist:read:admin`.

**Contacts within a list.** Individual contacts have their own pair. `contact_center_outbound_campaign_contacts:write:admin` creates, updates and removes a contact, and `contact_center_outbound_campaign_contacts:read:admin` gets and lists contacts.